`inference.credentials.send_as.header` picks the request header in which a self-hosted Claude Managed Agents server sends its model gateway credential, and it defaults to `Authorization`. A related key, `inference.credentials.send_as.scheme`, is the word written ahead of the credential. Its default depends on the header: `Bearer` under `Authorization`, and no scheme under any other header. The example sends the credential with nothing in front of it.

```yaml
inference:
  credentials:
    send_as:
      header: X-Gateway-Key
```